# Security review: "We have an IP allowlist, so our keys are handled"

**Proposal under review:** A team in a Claude Platform organization turned on IP allowlisting (beta), which accepts covered requests only from trusted IP ranges. The team plans to keep its long-lived Claude API keys unchanged.

**Comment 1: the benefit is real.** If one of these keys leaks, an attacker outside the listed ranges has a much harder time using it. That can prevent data leaks and lowers the chance of paying for abusive use.

**Comment 2: place is restricted, time is not.** The allowlist controls where a key works. It sets no limit on how long the key works. Please either give the keys a short expiration or move to Workload Identity Federation, which replaces keys with short-lived tokens. Doing so is safer than allowlisting alone.

**Comment 3: federation keeps the IP check.** Switching credentials doesn't remove the protection. The Messages, Message Batches, Token counting, Models, Files, and Skills endpoints are checked for Workload Identity Federation tokens just as they are for API keys. Claude Console UI access is restricted by the list too.

**Comment 4: check the scope of administrative keys.** The Admin API and the Compliance API fall under the allowlist when the calling key covers only this organization. The same condition holds in a Claude Enterprise organization.

**Comment 5: the Enterprise side differs.** If the company also runs a Claude Enterprise organization, note that an Enterprise Admin API key doesn't expire. The Enterprise allowlist doesn't shorten that key's life either.

**Requested change:** Add a short key expiration or a Workload Identity Federation migration to the plan, and keep the allowlist on.